When a request to archive a workload identity federation rule in the Claude API fails with HTTP status 403, read `error.details.error_code` in the response body. Besides the general HTTP errors that any method can return, the beta Archive Federation Rule endpoint has one specific code that can show up in that field with a 403 status, and it is `sandbox_egress_restricted`.